Having several Claude accounts or organizations is a common cause of sign-in trouble on Anthropic's learning site. The account active at claude.ai during authorization is the one that Claude Academy attaches to. If that wasn't the intended account, the remedy happens on claude.ai: log out there, log in again with the desired account, and then repeat the authorization from Claude Academy.